**Effects of archiving a credential on running sessions**

Archiving a credential in Claude Managed Agents (beta), like deleting it or archiving or deleting the vault that stores it, removes the secret from running sessions with no restart needed. Three cautions apply. The removal can take some time, so allow for a delay. The sessions do not stop, so interrupt them as well. And any token that the agent already fetched by using the secret remains in the sandbox.